**In our build pipeline I want Claude Code to run my preparation hooks and then quit. I don't want it to chat or wait for a prompt. Is there a way to do that?**

Use the `--init-only` flag:

```bash
claude --init-only
```

With this flag, Claude Code runs your `Setup` hooks and also your `SessionStart` hooks that have the `startup` matcher, then exits without starting a conversation. Keep that second group in mind, because people often expect only `Setup` to run. Whatever your `startup` SessionStart hooks do will also happen in the pipeline step. On success the command prints nothing to the terminal, so a silent exit is normal.